**Cheat sheet, please: lifetimes of the access token and ID token from signing in with Claude, and which one says who logged in?**

The access token lasts 1 hour. The token response shows this as `expires_in` of `3600`, with `token_type` set to `Bearer`. The ID token is much shorter: it expires 10 minutes after issue.

Identity comes from `id_token`, the only field in the response that identifies the person. It is returned when `scope` includes `openid`. Sign-in doesn't use `access_token` at all, because the ID token already carries the person's details.

To see what was granted, read the response's `scope` field, which lists the granted scopes. Signing in with Claude is a Beta Service, so endpoints, parameters, and behavior can change during the beta.